Pushing work from a Claude Code cloud session to GitHub depends on a permission when the session's code was uploaded from your machine: your GitHub connection needs push access to the repository in question. Without that access, the session can't push to the GitHub remote. The condition applies to any session that `claude --cloud` created from a repository bundle, the package Claude Code makes of a local repository.